**On-demand compaction (beta)**

On-demand compaction is a beta form of compaction on the Claude API. Compaction compresses conversation content that is still relevant but too bulky to keep verbatim by summarizing older turns. In its trigger-based form, it waits until the conversation crosses a token threshold, 150K input tokens by default. With the on-demand form, the developer requests the summary directly, without waiting for that trigger to fire.